A smart bird feeder sends each owner a short caption whenever a visitor lands. Claude writes the captions through the Claude API from a fixed prompt, and owners have no text box or setting that steers it. The two-person hardware company wonders whether to register every owner with Anthropic.

The registration in question is a Claude Platform user profile, which lets Anthropic tell one customer's requests apart from others'. The feeder owners are end users: people outside the company who use its product or service. Because they cannot direct or prompt the model, the company should ask its Anthropic account team before creating any user profiles.

The same route applies if Anthropic hasn't said that the platform needs profiles, or if part of the product is unclear. With no account team, the company asks Anthropic support at https://support.claude.com/en/articles/9015913-how-to-get-support.